**Q: Smallest request that enables automatic compaction for computer use with Claude Opus 4.7?**

Anthropic's May 13, 2026 article "Best practices for computer and browser use with Claude" gives this minimal call, which turns on autocompaction (server-side summarization of the conversation, in beta) with API defaults:

```python
response = client.beta.messages.create(
    model="claude-opus-4-7",
    max_tokens=16000,
    betas=["compact-2026-01-12", "computer-use-2025-11-24"],
    context_management={"edits": [{"type": "compact_20260112"}]},
    messages=[...],
    tools=[...],
)
```

To choose your own threshold and summarization prompt, the article's customized version adds two fields to the same edit. `COMPACT_PROMPT` is a string containing your summarization prompt, and the trigger fires on input tokens:

```python
{
    "type": "compact_20260112",
    "trigger": {"type": "input_tokens", "value": 150_000},
    "instructions": COMPACT_PROMPT,
}
```